A biostatistician reading a trial forecast worries that a figure misquoted during research could slip into the summary as though it were confirmed. She asks what happens to numbers that turn out wrong or cannot be confirmed.

In Anthropic's Clinical Trial Forecast skill (repository anthropics/life-sciences), each research answer file ends with a "Number check" section written by an independent checker. The integrator prompt, which directs the agent that writes one report section's synthesis, says how to act on it. Where the check says CORRECTED, the agent uses the corrected value and drops or flags the original. Where the check says a number is unverifiable, the agent still carries it, with an "(unverified)" mark. For every number, the primary citation is kept.

So the statistician can look for "(unverified)" to find unconfirmed figures and follow each number's citation back to check it.